**Q: A couple of our developers keep asking to try Code Mode, but our Code sessions are sandboxed. Is there a switch for that, and is it risky?**

The switch is `codeModeWithSandboxEnabled`, a boolean key for Claude Desktop on 3P available since version 19.39161.0. It lets people turn on Code Mode, which is experimental, in Code sessions that use the sandbox. The key is not available in the Admin Console.

The risk is that Claude's scripts then run outside the sandbox. If a web page or file misleads Claude, a script could act with the user's full access and reach hosts outside `allowedEgressHosts`. Other settings, such as `allowedWorkspaceFolders`, keep Code Mode off even when this key is on.